**Seeing which connectors members have asked for**

An administrator of a Claude Enterprise organization who wants to know which connectors members are requesting from claude.ai's connector directory can read that list through the Claude API. The newest demand appears at the top, because entries are ordered by how recently they were requested. The call for this is `GET /v1/organizations/connector_requests`, named List Connector Requests, part of the beta Connectors API. Organizations with HIPAA readiness enabled cannot use it.